**Q: How do I get a generated agent to run on its own after code is written, without someone asking for it each time?**

State that preference in the request you use to generate the agent. The AI-Assisted Agent Generation Template in the plugin-dev plugin for Claude Code (agent-development skill, anthropics/claude-plugins-official) advises, under "Include Triggering Preferences", that you tell Claude when the agent should activate. Its example concerns a test-generating agent:

```
"Create an agent that generates tests. It should be triggered proactively after code is written, not just when explicitly requested."
```

The second sentence carries the triggering preference. It asks for proactive activation after code is written, in addition to activation on an explicit request.